On Claude Code versions earlier than v2.1.284, an MCP server could be added with a success message and then never load. From v2.1.284, `claude mcp add` and `claude mcp add-json` refuse in that situation, exiting with code 1 and saying that managed settings allow only servers that plugins provide. The cause is an organization policy under which servers in `~/.claude.json` and `.mcp.json` aren't loaded: the managed setting `strictPluginOnlyCustomization`, set either to `true` or to a list containing `mcp`.